**`POST`, `GET`, and `DELETE` for organization webhook endpoints**

`POST /v1/organizations/webhooks` in the Admin API creates an organization webhook endpoint (Claude API, beta). Once the endpoint's ID is appended to the path, three methods act on that one endpoint:

```
POST   /v1/organizations/webhooks/{webhook_endpoint_id}
GET    /v1/organizations/webhooks/{webhook_endpoint_id}
DELETE /v1/organizations/webhooks/{webhook_endpoint_id}
```

In order, these update it, read it, and remove it. An update can change `url`, `name`, `description`, `enabled_events`, or `state`.